**Case comparison: deciding who gets more effort, before or after the attempt**

Two teams use Claude API models that expose the effort parameter, which scales thinking and tool-call depth. Each wants higher effort only where it is needed.

**Team A: code-porting jobs with a test suite.** Long-horizon coding showed a real tradeoff in Anthropic's runs: a step down in effort gave up single-digit points of pass rate for a substantially lower cost per task. Research and knowledge work, by contrast, was nearly flat. Team A does not want to lose those points, and its tests reveal failures. It runs every job at a low setting and repeats only the failures at a higher one. In Anthropic's coding runs, this matched or slightly exceeded the pass rate of using the higher setting throughout, for a little over half the cost with failed attempts included. The team budgets for running the tests and treats the saving as the benefit.

**Team B: a conversational analytics assistant with no checker.** Lacking a usable failure signal, it cannot use the retry pattern. It must choose effort before each user turn. A known task type would settle this, but its users type freely, so it considers a classifier. The classifier's cost and its wrong calls reduce the saving, so the scheme goes through the eval first.

**What both teams check.** Neither assumes that the top level is the right escalation target. The highest settings on long-horizon coding bought little for a large cost multiple, and one deep-research benchmark barely moved across `low`, `medium` and `high` as cost climbed. These published results are directional and differ by model; each team's own effort sweep decides whether more effort still improves accuracy.